Hannah, a data engineer, spent half an hour with Claude Code mapping out a pipeline refactor while her files stayed untouched by its editing tools. She said yes to the proposal, and edits began straight away. She had assumed a second step would be needed before anything changed.

That is how plan mode ends. Plan mode is the Claude Code permission mode for researching and proposing changes, and approving the plan exits it. The session then switches to whichever permission mode the selected approve option describes, and Claude starts editing. **Yes, and use auto mode** puts the session in auto mode, where routine permission prompts disappear. **Yes, manually approve edits** has her review each edit individually.

If Hannah wants more discussion before any work begins, she should not approve. Choosing **No, keep planning** leaves the session in plan mode and lets her tell Claude what to change.